## Mix-up attacks and the issuer check in MCP authorization

An OAuth mix-up attack occurs when an attacker causes a client to associate an authorization response with the wrong authorization server, which can lead to token leakage or privilege escalation. Model Context Protocol (MCP) clients increasingly operate where several authorization servers and identity providers coexist, which makes the attack realistic.

SEP-2468, an MCP proposal created 2026-03-25 that reached Final status, is a mitigation against this attack. It relies on the `iss` (issuer) parameter defined in RFC 9207, which binds a response to a specific authorization server. The security considerations for the mechanism itself are found in RFC 9207 Section 4.

Two conditions carry the mitigation. The first concerns timing: the client must know which issuer it expects before the user is redirected to the authorization server. The second concerns matching: the expected and received values are compared as plain strings, and they must be exactly equal.

The reference implementations in the MCP Go SDK and the MCP TypeScript SDK share the same behavior. Each records the expected issuer prior to the redirect and then handles the response as follows:

| Response | Server advertises `authorization_response_iss_parameter_supported: true` | Outcome of the issuer check |
| - | - | - |
| `iss` equals the recorded issuer | Either way | Passes |
| `iss` differs from the recorded issuer | Either way | Rejected |
| `iss` absent | Yes | Rejected |
| `iss` absent | No | Not rejected for the absence |

Because a Final SEP is a historical record of the accepted design, the current MCP specification and its changelog are the authority on present requirements.